**Q: I'm checking a generated slide against the spec. What font sizes does S&P Global's funding-digest skill call for?**

Seven text styles are defined by the funding-digest skill in the S&P Global plugin (anthropics/financial-services repository) for its one-slide PowerPoint:

- The title is 28–32pt, bold, white on the near-black header bar.
- Stat numbers are 36–44pt, bold, near-black.
- Stat labels are 10–12pt in medium gray.
- Takeaway text is 12–14pt, near-black and left-aligned.
- Table text is 9–11pt, near-black, with gray for secondary columns.
- Link text is 9–10pt in muted blue.
- The footer is 8pt in medium gray.

The stat numbers are therefore set larger than the title.